**Our reverse proxy drops oversized bodies before they reach the Inference hooks handler. Is the file at least blocked when that happens?**

It depends on your failure handling, because a rejection is not a deny. Any rejected file frame counts as a webhook failure, and an HTTP `413` is a failure like any other. With failure handling set to **Allow the request**, the uploaded file proceeds without inspection.

There is a second cost. Outside shadow mode, these failures count toward the circuit breaker, and a trip stops prompt checks as well as file checks. To block a file, respond with HTTP 200 and a deny verdict:

```json
{
  "action": "deny"
}
```

File checks are in beta, and Inference hooks are limited to Claude Enterprise organizations.